Out-of-order delivery is possible when an agent consults its advisor model in Claude Managed Agents (beta; not on Amazon Bedrock). The usual pattern is `session.thread_created`, then `session.thread_status_running`, then the advice, then `session.thread_status_idle` (`stop_reason: end_turn`) and `session.thread_status_terminated`, all tied to a platform-spawned thread that ends itself. The advice can nevertheless show up after those last two events. A client that needs to know the guidance was delivered should wait for the event that actually carries it, `agent.thread_message_received`.